**Subagents that have their own subagents. Is that allowed if I list them under `workflows` instead?**

No, the rule covers both lists. Claude Managed Agents (beta) lets an agent delegate to only one level of agents. If `subagents.predefined_agents` or `workflows.predefined_agents` references another agent that has `multiagent` set, the create or update request fails with a 400 validation error. You meet this failure when you save the listing agent, whether you're creating it or updating it later.

As an example, take a security agent whose definition includes a `multiagent` block so that it can hand work to a scanner agent. Your lead agent can't list that security agent in either place. Choose referenced agents that don't have `multiagent` set.